**If my `organizationInstructions` text runs long, Claude Desktop just cuts off the end, doesn't it? Also, my line breaks don't fit in Intune.**

It does not shorten anything. On third-party (3P) deployments of Claude Desktop, `organizationInstructions` (since version 1.37937.0) appends text to Claude's system prompt, and a value over 3,000 characters is ignored with a configuration error. None of an oversized value is used, so trim it yourself before deploying.

The line-break problem comes from the delivery method. The Group Policy (ADMX) and Intune text box holds a single line. To deliver instructions with several lines, use a format that keeps line breaks: a JSON file, a `.mobileconfig` file or a `.reg` file.